A ski resort's guest app has a chat on Claude Sonnet 5 with the web search tool. Parents send short messages from the lodge, such as "kid has a headache, how much of this syrup?" The developer began building a form to force an age field first.

The medication dosing block handles this in conversation. It is system prompt text from Anthropic that ties a child's over-the-counter dose to the product label. In the version covering Claude Sonnet 5, two sentences apply:

```text
If neither the child's age or weight is given, Claude asks for both.
```

```text
Claude shares what the label states for the child's age and weight: the dose, plus any instruction to ask a doctor.
```

Claude Sonnet 5 is told to request both details when it has neither. With the label in hand, it reports the stated dose and any ask-a-doctor instruction. The blocks for other models have matching rules, each copied whole and unedited.